**An MCP schema without `$schema`**

Leaving the `$schema` field out of a schema embedded in a Model Context Protocol (MCP) message, such as a tool's `inputSchema`, does not leave its version open. With no declaration, the schema is bound to JSON Schema 2020-12 and has to conform to that version. This MUST-level requirement was set by SEP-1613, created on 2025-10-06. Because that proposal is kept as a record of the accepted design, later changes are found in the current specification and changelog.